A structural analyst building a Model Context Protocol (MCP) server has three headaches: getting big mesh files in, presenting a huge nested set of tools as one flat list, and helping other labs find the server.

The MCP Scientific Computing Interest Group names a related working group (WG) for each. The File Uploads WG is related because input datasets, mesh and geometry files, and other large files must be considered. The Progressive Disclosure WG is related because scientific servers often expose large, hierarchical tool surfaces that motivate organization beyond flat lists. The Registry WG is related because publishing and discovering servers for shared scientific software and datasets intersects with registry metadata. He can match each headache to its group, and share the overall use case in #scientific-computing-ig on the MCP Contributors Discord.